Every morning Marcus, a warehouse operations lead, has Claude in Outlook send a Teams message to the shift supervisors. Each time he must approve it, and the card offers no way to skip future prompts, although other cards do.

This is how Claude for Outlook treats certain actions. Some always need the user's approval, so their cards carry no "Always allow" button. Sending mail or Teams messages through the Microsoft 365 connector is one such action. A connector is separate from the add-in's own access, and unlike the add-in, it can send.

Marcus can recognize the case by the wording on the card: "This tool requires your approval each time it is used." He approves each send as it comes. A card reading "Your organization requires approval each time this tool is used" has a different cause, which is a restriction set by his Claude organization's admins.